**Q: Odd thing: `/claude-api latency-optimize` asked me about cost, metric and percentile, but never how much quality could drop. Why skip it?**

Most likely it found no eval in your project. The quality question compares each change's eval score with today's, so it doesn't apply when there's nothing to score against. In its place the subcommand says: "No eval, so quality can't be checked. I'll label results 'quality not checked'." Timings from your Claude project then carry that label, and changes remain proposals, since none can be called a win until an eval shows quality held. A question is also left out when your request already answers it, so check whether you stated a quality limit up front.